# How to generate a clean, cache-sharing session memory in Python

These steps follow the instant compaction pattern in the Claude Cookbook's session memory compaction recipe, which uses the Anthropic Python SDK and `claude-sonnet-4-6`. Session memory is a summary of a long chat, written in the background and swapped in when the context fills.

**1. Reuse the chat's system prompt.** Pass the same `system` value that the main conversation uses. This allows the summarization request to share the chat's prompt cache.

**2. Append the instructions as a final user message.** `SESSION_MEMORY_PROMPT` is the recipe's compaction prompt. `add_cache_control` is its helper that converts messages to list format and puts `cache_control` on the last user message.

```python
response = client.messages.create(
    model=MODEL,
    max_tokens=5000,
    system=self.system_message,
    messages=add_cache_control(messages)
    + [{"role": "user", "content": SESSION_MEMORY_PROMPT}],
)
```

**3. Strip thinking blocks from the result.** Text inside `<think>...</think>` tags is not needed in the session memory. The recipe removes it from the initial memory and from every updated one.

```python
def remove_thinking_blocks(text: str) -> tuple[str, str]:
    import re
    matches = re.findall(r"<think>.*?</think>", text, flags=re.DOTALL)
    cleaned = re.sub(r"<think>.*?</think>\s*", "", text, flags=re.DOTALL).strip()
    return cleaned, "".join(matches)

summary, _ = remove_thinking_blocks(response.content[0].text)
```

The function returns the cleaned text first and the removed blocks second, and the recipe discards the second value.

**4. Decide how updates are written.** The demo holds the memory in the `session_memory` attribute and regenerates all of it on each update, a choice made for demonstration. In production you would write it to a `session_memory.md` file, and you may prefer to apply updates as a file edit in place of full regeneration.